To mark an upload as a PDF named `report.pdf`, a Go program has to attach that name and the content type `application/pdf` to the reader it sends. The Claude Files API upload is multipart-encoded, and the Go SDK attaches both values through the `anthropic.File()` helper:

```go
meta, err := client.Files.Upload(ctx, anthropic.FileUploadParams{
    File: anthropic.File(report, "report.pdf", "application/pdf"),
})
```

A text file follows the same reader, filename, content-type order: `anthropic.File(f, "upload_me.txt", "text/plain")`. Calling `client.Files` this way, without a beta header, requires SDK 1.65.0 or later.